**Q: Will the MCP Financial Services Interest Group tell my institution how it should implement MCP?**

It avoids doing that. The Financial Services Interest Group (FSIG) steers clear of institution-specific prescriptions, and it equally avoids duplicating protocol development. Its attention goes to what carries across firms. The group collects use cases from multiple institutions, documents the constraints they have in common, and shares public examples that show how existing Model Context Protocol (MCP) primitives can be combined with complementary implementation patterns inside the current spec. From that material it picks out reusable patterns and notes the gaps. You can expect examples and patterns to learn from, while a design prescribed for your one institution is not something FSIG sets out to produce.